# Troubleshooting: the "You should know" mod won't enable in Claude Code

**Symptom.** You run the following at the Claude Code prompt and are told that the plugin isn't installed in this project, or that it's blocked by your organization's policy:

```text
/plugin enable cc-plugin-you-should-know@builtin
```

Those messages appear when the mod is missing from `/plugin`. "You should know" is a built-in plugin, off by default, that posts short notes about things you may have overlooked. Check each condition below.

1. **Version.** Claude Code must be v2.1.287 or later.
2. **Organization.** The mod has to be available for your organization.
3. **Connection.** `/plugin` lists it when you reach the Claude API directly, using a claude.ai account or a Console API key. It stays unlisted through an LLM gateway or a Claude apps gateway, and when your key comes from an `apiKeyHelper`.
4. **Feature flags.** A direct connection isn't sufficient if the session doesn't fetch the feature flags the mod relies on. Having `DISABLE_TELEMETRY` set is one example.
5. **Fresh install or upgrade.** The first session afterward omits the mod if its flags haven't arrived yet.

**Enabled, but nothing shows.** A note appears only when a check finds something, and checks run from time to time during longer tasks. To observe them, set the debug variable in your shell first and then start Claude Code:

```bash
export CLAUDE_CODE_YOU_SHOULD_KNOW_DEBUG=1
claude
```